**Q: I have a working hook in `settings.json` and want to ship it inside a Claude Code plugin. Do I need to rewrite it, and where does it go?**

No rewrite is needed. Create `hooks/hooks.json` at the plugin root and give it a top-level `"hooks"` key. The contents use the same shape as the `hooks` object in `settings.json`, so your existing hook can be pasted in as it is.

```json
{
  "hooks": {
    "PostToolUse": [
      {
        "matcher": "Write|Edit",
        "hooks": [
          {
            "type": "command",
            "command": "\"${CLAUDE_PLUGIN_ROOT}/scripts/format.sh\""
          }
        ]
      }
    ]
  }
}
```

The plugin manifest also has a `hooks` key. If you use it alongside `hooks/hooks.json`, Claude Code loads the hooks from both places.